**Python: I need per-call timing logs with an ID for my Claude browser agent, and I want to filter page text. Example?**

Subclass your driver for the Anthropic Python SDK's beta browser toolset and override `execute`. Below, `MyBrowser`, `log` and `redact` are your own code:

```python
import time


class TracedBrowser(MyBrowser):
    def execute(self, context, name, input):
        started = time.monotonic()
        result = super().execute(context, name, input)
        elapsed_ms = (time.monotonic() - started) * 1000
        call_id = context.tool_use.id if context.tool_use else "-"
        log.info("%s %s %.0fms", call_id, name, elapsed_ms)
        return redact(result) if name == "get_page_text" else result
```

The call ID comes from `context.tool_use.id`, with `"-"` as a fallback when `context.tool_use` is absent. `name` identifies the member (the tool Claude called), so only `get_page_text` results get changed. Because the override makes the SDK count every member as implemented, disable unserved members with `configs` first.